Deleting the thinking configuration from a Claude API request does not switch thinking off on Opus 5+ or Sonnet 5+. On those models, a request with only `model`, `max_tokens` and `messages` is treated the same as one that spells out the adaptive setting. A developer who removes the field from TypeScript code aimed at Claude Opus 5.6, for instance, still ends up with the equivalent of `thinking: {type: "adaptive"}`.